Maintenance logs from a city bike-share's docking stations pile up weekly, and a developer wants the existing analysis agent to be able to split the review among many agents on its own. Which setting grants that?

The feature is dynamic workflows in Claude Managed Agents, which let the agent write a program that the server runs in the background across many agents in phases. Set the agent's `multiagent` field to:

```json
{"type": "multiagent_20261001", "workflows": {"type": "enabled"}}
```

Workflows already default to enabled on the `multiagent_20261001` type, but it is best to write the setting out. The type needs the `managed-agents-2026-04-01` beta header, which the SDK sets automatically on `client.beta.agents.*` and `client.beta.sessions.*` calls. Amazon Bedrock takes only the `coordinator` type, which can't start workflow runs. Add a `system` prompt line saying when to start a run, and set a session budget.